"Their developer docs look great. Can't you just write something that talks to it?" asks Dev, who owns a bicycle repair shop and has found that his booking software publishes a tidy programming interface.

Under the build-connector skill of Anthropic's Small Business plugin, the answer is no. The skill states: "There is no direct-API build path." Even when a tool has a clean, documented REST API, Claude is told not to hand-build a connector against it. That code would become the business's to maintain, including token plumbing, rate limits and silent vendor changes, and nobody at the business will maintain it.

When the Claude connector directory has nothing for Dev's tool, the build path is Zapier. If the tool is not on Zapier either but can email or drop a file on a schedule, a scheduled export comes next.